**Distributed lock for singleton jobs**

A distributed lock is what the Zoom plugin's distributed meeting fallback reference recommends for shared singleton jobs, meaning work that only one instance should perform at a time. It gives two examples: token refresh rotation and the leader of the reconciliation scheduler. In its sample code these jobs use the lock keys `zoom:s2s-token:refresh` and `zoom:reconcile:leader` respectively.